**I'm new to this. Could someone show me a working curl command for getting a plugin version from Anthropic's API?**

Here is a call to the Get Plugin Version endpoint of the Claude Plugins API:

```bash
curl https://api.anthropic.com/v1/organizations/plugins/$PLUGIN_ID/versions/$VERSION \
    -H 'anthropic-version: 2026-10-21' \
    -H "Authorization: Bearer $ANTHROPIC_API_KEY"
```

Set `PLUGIN_ID` to the Plugin's ID (prefixed `plugin_`) and `VERSION` to a Plugin Version ID (prefixed `pluginver_`) or `latest`. `ANTHROPIC_API_KEY` holds an Admin API key with the `read:plugins` or `read:org_audit` scope, or a Compliance Access Key with `read:compliance_org_data` while the Compliance API is enabled. The `anthropic-version` header is needed because this request sends no beta header. It works only for Claude Enterprise organizations without HIPAA readiness enabled.